# When Claude Code's commands leave the Bash sandbox

Bash sandboxing in Claude Code limits where Claude's shell commands can write and which websites and servers they can connect to. Those limits do not cover every command. Some commands can run outside the sandbox with no sandbox limits at all, and they get there by several routes.

The first route is deliberate exclusion. A command that you list in the `sandbox.excludedCommands` setting is one that you have chosen to run unsandboxed.

The second route is the unsandboxed retry. By default, Claude can ask to run a command again outside the sandbox, for example after the command fails. Who answers that request depends on your permission setup. In the Manual permission mode you see a prompt, and in a terminal the prompt's title includes the word **unsandboxed**. The request can also be approved with no prompt by any of these:

- an allow rule that matches the command
- the classifier that reviews Claude's actions in auto mode
- `bypassPermissions` mode

The third route opens when the sandbox itself is not running. The sandbox has a startup check, which can fail when bubblewrap, one of the two programs that the Linux sandbox uses, isn't installed. By default, a failed check means that Claude's commands run unsandboxed. Typing `/status` reveals this state: it shows a **Sandbox not running** line along with the reason. That line requires Claude Code v2.1.327 or later, so its absence on an earlier version says nothing about whether the sandbox started.